PHI, or protected health information, includes any individually identifiable health information, and on the Claude API it typically shows up in three places. The first is message content, meaning prompts and Claude's responses. The second is attached files such as images and PDFs. The third is file names or metadata associated with message content. Under Anthropic's Business Associate Agreement (BAA), four other fields are not expected to contain PHI: workspace names, user information (name, email, phone number), billing data, and support tickets.